A Go program that has to create, read, change, list, delete or archive the credentials in a vault, or run MCP OAuth validation on one, works with endpoints that all begin with `/v1/vaults/{vault_id}/credentials`. The Anthropic Go SDK gathers these seven operations in one beta service that sits beneath `client.Beta.Vaults`. That service is `client.Beta.Vaults.Credentials`, and its methods, in the same order, are `New`, `Get`, `Update`, `List`, `Delete`, `Archive` and `MCPOAuthValidate`.

```go
// credentialID is a string; params is an anthropic.BetaVaultCredentialGetParams
credential, err := client.Beta.Vaults.Credentials.Get(ctx, credentialID, params)
```